**"Check how you read tool input"**

This item in the Claude Opus 5.6 migration checklist asks developers to review the way their Messages API code reads tool input. Its scope is narrow: it appears for Claude Opus 4.5 and Claude Opus 4.1 and for no other starting model. Projects coming from Claude Opus 4.6, 4.7, 4.8, 5 or 5.5, or from Claude Sonnet 5, 5.5 or 5.6, do not see it in their list.